**Updating a memory from the command line**

With a memory store ID, a memory ID and an API key in environment variables, curl can update a memory on the Claude API at `api.anthropic.com`:

```bash
curl https://api.anthropic.com/v1/memory_stores/$MEMORY_STORE_ID/memories/$MEMORY_ID \
    -H 'Content-Type: application/json' \
    -H 'anthropic-version: 2026-10-21' \
    -H 'anthropic-beta: agent-memory-2026-07-22' \
    -H "Authorization: Bearer $ANTHROPIC_API_KEY" \
    -d '{}'
```

The `{}` body is where fields such as `content` or `path` would go, and `anthropic-workspace-id` may be added as an optional header. This is the beta Update a Memory endpoint, called with the beta header `agent-memory-2026-07-22`.